Payroll-prep, a skill in Anthropic's Small Business plugin, checks for four kinds of missing or broken time-clock punches. A clock-in with no clock-out always fires a flag, because the hours for that shift are unknown. A clock-out with no clock-in gets the same treatment. A zero-length shift, meaning in and out within a few minutes, is usually a double-tap but is still asked about. Overlapping shifts, where one person has two entries covering the same clock time, are flagged and never merged.